The Claude Code version you need for pull request work depends on the code host: v2.1.333 is the minimum for GitHub, and v2.1.348 is the minimum for the other hosts. Git has to be 2.38 or newer. Native Windows adds two conditions for the watch, the stage in which Claude keeps checking and fixing the pull request: Git for Windows and Claude Code v2.1.339 or later. These requirements apply to `/ship` and `/steward`, both typed in a local clone.